**Q: Any hard rules for K–2 science in `k12-lesson-plan-creation`? Could a video of something far away be the hook?**

Not as the primary hook. The science reference of Anthropic's `k12-lesson-plan-creation` skill sets three non-negotiables for K–2 lessons. First, phenomena must be directly observable, which excludes abstract explanations and videos of distant phenomena as the primary hook. Second, investigation comes before explanation: students collect data first, and the teacher does not explain the phenomenon before they investigate. Third, models are the primary representation, and the skill defines these as drawings that show mechanism, not just illustration. Claude is told to apply the K–2 structure once the grade level places the lesson in that band.